Some Claude Platform geography settings can be edited later and one cannot. A workspace's allowed and default inference geos can be changed in the Claude Console where the platform makes them configurable, but the location for stored data and endpoint processing (code execution and image transcoding, for example) is locked in at creation. That locked setting is called workspace geo. Currently `"us"` is its only option, and setting it means creating a new workspace.